**A ready-made structure for reviews in Claude Cowork**

Managers who would rather not design a review workflow from scratch can start with one that already collects a direct report's work for the period and drafts the review against their own framework. In Claude Cowork, that workflow is the `/performance-review` skill from the Human Resources plugin. Self-assessment, manager template and calibration prep are the pieces it uses to organize the review.